**Q: Fable 5 vs Mythos 5: two names for one product, or a real split? And are there strings attached to either?**

A: They were two separate models that Anthropic launched together on June 9, 2026. Claude Fable 5 (`claude-fable-5`) was, at that time, the most capable model open to all customers. Claude Mythos 5 (`claude-mythos-5`) was for Project Glasswing participants.

The headline specifications matched. Each model had a 1M token context window by default, 128k max output tokens, and always-on adaptive thinking.

Claude Fable 5 did come with a condition on data handling: it required 30-day data retention and was not available under zero data retention.